# Design Note: Where Configuration Lives in the Claude Cookbook LlamaIndex Pipeline

The Claude Cookbook notebook "RAG pipeline with LlamaIndex" (March 1, 2024) builds a retrieval-augmented generation (RAG) pipeline in Python, meaning that questions are answered from retrieved documents. Its model configuration is concentrated in the first of six steps. After the LLM and embedding model are set up, the remaining five steps download the data, load it, index it, create a query engine, and run a query.

Two separate models are involved. The LLM is Claude Opus 5.5, and the embedding model comes from Hugging Face: `BAAI/bge-base-en-v1.5`, constructed with the `HuggingFaceEmbedding` class from `llama_index.embeddings.huggingface`.

Both objects are then assigned to `Settings`, a LlamaIndex object imported from `llama_index.core`. A third assignment on the same object fixes the chunk size at 512. The whole of step one looks like this:

```python
from llama_index.embeddings.huggingface import HuggingFaceEmbedding
from llama_index.llms.anthropic import Anthropic
from llama_index.core import Settings

llm = Anthropic(model="claude-opus-5-5")
embed_model = HuggingFaceEmbedding(model_name="BAAI/bge-base-en-v1.5")

Settings.llm = llm
Settings.embed_model = embed_model
Settings.chunk_size = 512
```

None of the notebook's later calls takes `llm` or `embed_model` as an argument. The variables appear only where they're created and where they're assigned to `Settings.llm` and `Settings.embed_model`. A reader who wants to know which LLM, which embedding model or which chunk size the pipeline is configured with finds all three in this one block, ahead of the code for loading, indexing and querying.